Callers can only resend what they received. With preserved thinking, a Claude API conversation continues correctly when every assistant turn goes back with its full `content` array, and a response filter in a proxy, gateway or library that discards blank-looking blocks makes that impossible. The reasoning in such a block is encrypted in its `signature`, so nothing is missing from it. Two things should reach the caller intact: thinking blocks whose text is empty, and the array named `input_transformations`.